Steering Claude's reply by supplying the final assistant message yourself fails on Claude Mythos Preview and on Claude 4.6 and later models. The technique is called prefill, and these models don't support it. The Claude API returns a 400 `invalid_request_error` reading "This model does not support assistant message prefill. The conversation must end with a user message." To fix the request, finish the conversation with a user message and move the steering into structured outputs (where the model supports it), the system prompt, or `output_config.format`.